**Q: We want Claude Tag on our data warehouse, but I can't find BigQuery in the list when I add a connector. Is it unsupported?**

BigQuery is supported, but you add it differently. Claude Tag has connection guides for two data warehouses, BigQuery and Snowflake. BigQuery is marked (custom), and services with that mark don't appear in the **Add a connector** list. Choose **Custom connector** and follow the Connect BigQuery guide. Snowflake doesn't carry the (custom) mark and has its own guide, Connect Snowflake. For either warehouse, connect a dedicated account for Claude, because whatever that account can reach is available to every member of the channels where the connector applies.